`.github/ISSUE_GUIDELINES.md` is the Issue & Contribution Guidelines file of the Claude Cookbooks repository, anthropics/claude-cookbooks on GitHub. It opens with three steps to take before filing an issue. A contributor should search the existing issues, since the question or bug may already be reported; check the Claude Documentation at docs.claude.com, where many questions are answered; and review CONTRIBUTING.md for development setup and contribution guidelines.